**Q: Once interviews are underway with Tracy AI Interviewer, what can I actually see, and must I wait until everyone has finished?**

You don't need to wait. A host using Qode's Tracy AI Interviewer plugin for Claude can ask for results at any time. For each participant you can see two things. The first is whether that person completed the interview. The second is a summary of their answers against the fields you chose. Those fields are set up with the interview, when Tracy AI Interviewer suggests what each result should report based on who you want to interview and what you want to learn. The listing tells hosts to review every result themselves before acting on it.